Lucas tests an internal dashboard that shows whether a coworker's request for extra Claude spending has been settled. He needs a realistic mock record for the "settled" screen, and his hand-written fixture uses invented values and dates like "Dec 27".

The dashboard reads from the Claude API's Get Spend Limit Increase Request endpoint (`GET /v1/organizations/spend_limit_increase_requests/{spend_limit_increase_request_id}`), whose example response supplies better values. This excerpt shows the relevant fields:

```json
{
  "created_at": "2019-12-27T18:11:19.117Z",
  "period": "daily",
  "resolution": {
    "type": "decision"
  },
  "resolved_at": "2019-12-27T18:11:19.117Z",
  "status": "approved"
}
```

In that example, `status` is `"approved"` and `period` is `"daily"`. The `resolution` field is an object, `{"type": "decision"}`, rather than a plain string. Both `created_at` and `resolved_at` are timestamp strings with milliseconds and a trailing `Z`. Lucas copies these into his fixture.